**I pay for Claude Pro on my work email, and we're being moved to Enterprise through a domain claim. Do I need to cancel it myself?**

That depends on whether you bought it through the Apple App Store. At the 30-day deadline of a Claude Enterprise domain claim, paid Pro and Max subscriptions are automatically canceled with a prorated refund, and any usage credits remaining on the account are refunded as well.

App Store purchases are the exception. Domain claiming can't cancel App Store subscriptions, so anyone who purchased Pro or Max through the Apple App Store has to cancel the subscription themselves in their Apple ID settings.